A fitness coach is building a promo from three short clips and needs the presenter to sound like the same person in all three. The UGC video pipeline in the QuickDesign skill (anthropics/claude-plugins-community repository) handles this with an audio reference, called `audio_urls` in Seedance 2.0 reference-to-video. Once Segment 1 is rendered and approved, its audio is extracted and passed to Segments 2..N with `--reference-audio`, so Seedance natively matches the voice character:

```bash
quickdesign video extract-audio <seg1.mp4> -o <seg1-audio.mp3>
quickdesign video generate \
  --provider seedance \
  --reference-image <segN-ref.png> \
  --reference-audio <seg1-audio.mp3> \
  --aspect-ratio 9:16 --duration <Ns> --resolution 1080p \
  --wait -o <segN.mp4> \
  -p '<@Image1 + action + dialogue + no-music + no-subs + 9:16>'
```

As evidence, the pipeline document reports that in validation a measure it calls ZCR stayed within about 0.001 of the Segment 1 baseline.